**We've always turned thinking off with `{"type": "disabled"}`. After pointing that code at Claude Opus 5.6, every call fails. Is the syntax different now?**

No new syntax exists for it, because Claude Opus 5.6 has no off switch for thinking. A Messages API request to `claude-opus-5-6` that carries `thinking: {"type": "disabled"}` gets a 400 error with this message:

```text
"thinking.type.disabled" is not supported for this model. Use "thinking.type.adaptive" and to minimize thinking, set "output_config.effort" to "low".
```

The message names the fix. Set the type to `"adaptive"`, or drop `thinking` from the request (the field is `Thinking` in C# and Go). To keep thinking to a minimum, set `output_config.effort`, the setting that governs how much the model thinks, to `"low"`.